**A repair photo and a cited manual entry**

A repair assistant could give Claude a photo of a broken part together with matching entries from the company's own search index. Reading and analyzing the photo is the role of vision. For Claude to cite the entries in the same manner as web search results, the application places them in content blocks that include a source and title, known on Claude Platform as search results.